**`tool_use_rewritten` in preserved thinking**

`tool_use_rewritten` (kind `blocks_modified`) is the pattern the Claude API reports when an earlier `tool_use.input` was re-encoded or normalized on replay. That change fails the prefix check, which requires the conversation before a replayed `thinking` block to be unchanged. Typical culprits are input normalizers and `to_dict` calls on tool calls. Echo the input exactly as received and normalize a copy for execution only, as in this Python sketch, where `tool_use` is the block as a dict and `normalize` is the application's own function:

```python
import copy

args = normalize(copy.deepcopy(tool_use["input"]))  # for execution
# tool_use goes back into messages untouched
```